An agent that calls tools over several turns can still stream its replies. In TypeScript, with the Anthropic SDK for the Claude API, this is done by putting two calls inside the tool-use loop: `client.messages.stream()` delivers events as they are generated, and `stream.finalMessage()` supplies the complete message object for the loop to work with. This combination of `stream()`, `finalMessage()` and a tool-use loop is known as the streaming manual loop.

```typescript
// inside the tool-use loop, after client.messages.stream(...)
stream.on("text", (delta) => process.stdout.write(delta));
const turn = await stream.finalMessage();
```